Six sales jobs map to six component names in one Claude marketplace plugin. Logging calls is call-logging, finding CRM (customer relationship management) records is lead-lookup, and acting on new bookings is meeting-booked. Contacting new leads is new-lead-follow-up, handling proposals is proposal-tracking, and initial configuration is sales-setup. Apart from these, a component called SessionStart runs at the start of a session. Together they make up what is included in Zapier for Sales.